Holding a Business Associate Agreement (BAA) with Anthropic affects where a company can run Claude with safeguards. For such a company, two platforms are currently ruled out: Claude Models on Google Cloud (Google managed) is one, and Amazon Bedrock is the other. The offering that's unavailable there under a BAA is Enterprise Frontier Safeguards (EFS), which is in beta.